**Reading "received" and "sent" in Managed Agents thread message events**

`agent.thread_message_received` means that a message from another thread arrived on the thread whose stream you are reading. Its counterpart, `agent.thread_message_sent`, means that this same thread sent a message. In Claude Managed Agents (beta), neither name is fixed to the primary agent or to subagents; both are relative to the stream where the event shows up. A task handed out by the primary thread's agent is therefore an `agent.thread_message_received` event when seen on the child thread's own stream.